Nisha, a backend developer, has been asked to add Pine Labs checkout to a web app that she inherited. She wants starter code that fits the project's framework and API documentation that is current.

Pine Labs Payments Assistant, a plugin for Claude, gives developers both. It generates Pine Labs checkout integration code for six stacks: Django, Flask, FastAPI, Express, Next.js or Gin. Its integration tools read the project's dependency files to detect which stack is in use, then generate code for the developer to review before applying. It also pulls the right API reference from the live OpenAPI specs. Nisha's app is built on FastAPI, which is supported, so she asks Claude for the checkout integration, reads through the generated code, and applies it after that review.